Tier 2 of the seven-tier access ladder in the Claude for Manufacturing plugin's custom-connector skill is a community or third-party MCP (Model Context Protocol) server. The skill instructs Claude to do the searching itself: "Search for it; do not tell the customer to." Claude is to query the public MCP registries and the vendor's community with whatever tools the session has, then report each hit marked as community and unverified. If the session has no search tool, Tier 2 is reported as not checked, with that reason, and the ladder moves on in the same turn.